A developer at a freight brokerage is building a chat bot for the dispatchers. Zoom will post several kinds of notices to her server, and she wants one entry point that sorts them. The Team Chat chatbot setup example in the Zoom plugin (`partner-built/zoom-plugin` in the `anthropics/knowledge-work-plugins` repository) does this in `routes/webhook.js`. A webhook is a URL that Zoom calls when an event happens.

The handler works in a fixed order. It calls `verifyZoomWebhookSignature(req)`, which throws an error when the signature headers are missing or the signature does not match, so such a request never reaches the routing code. Next it reads the event name and data from the body, and a `switch` picks the branch.

```javascript
async function handleWebhook(req, res) {
  try {
    // Verify signature
    verifyZoomWebhookSignature(req);

    const { event, payload } = req.body;

    switch (event) {
      case 'bot_notification':
        return handleBotNotification(payload, res);
      // other cases
    }
  } catch (error) {
    // error responses
  }
}
```